An IT administrator at a logistics firm looks after the company's Claude Enterprise account. Several departments want Claude connected to outside tools, and she would like to set up those connections once for everybody, using the sign-in system that the company already runs for its staff.

Anthropic's enterprise-managed auth addresses this goal. It lets an organization provision MCP connectors for its whole Claude account through its identity provider, or IdP, the service that manages employee identities and logins. The feature covers both Team and Enterprise accounts, so a firm on a Team account could use the same route.

Enterprise-managed auth is in beta, and entry is by waitlist. To join the beta, the administrator goes to https://claude.com/form/ema-waitlist, the page headed "Join the waitlist for enterprise-managed auth", and fills out the form there.